**Worked example: an investigation entry in the On-Call Kit's incident log**

Anthropic's On-Call Kit includes a sample investigation in `templates/lessons.md`, dated 2026-06-22 and titled "deploy-status webhook went dark," tagged `#deploy-rollout`. Investigation entries keep the trail of long or inconclusive work so that later sessions don't repeat its dead ends. The format's heading is `## {{date}} · Investigation: {{what}} · #{{tag}} · {{thread link}}`, followed by a step/result table of linked ✅ or ❌ marks and four fields.

The sample's table shows ✅ for the webhook config and the receiver endpoint's health, ✅ "on paper" for receiver auth, and ❌ for an end-to-end delivery, with none seen in 6 days.

**Checked out on paper** lists everything that should make the system work, each item verified: here config, endpoint and permissions. The template calls this the signature move before declaring a mystery.

**Could not verify** says what remains unchecked, why, and the exact one-line command the owner should run: "hand the human a grep, not a mystery." The sample's gap is which identity actually arrives at the receiver.

**Rabbit holes eliminated** matches each hypothesis to the evidence that killed it. "Receiver was down" fell to an uptime graph that stayed flat-green all week, and "config reverted" fell to unchanged template history.

**Confidence** gives an approximate percentage and names the remainder: ~70% that the sender's identity is rewritten in transit, with 30% on a silent drop between proxy hops.

The sample later graduated into `skills/triage/references/deploy-rollout.md`. Graduation applies when a tag has 3 entries sharing a mechanism, or when an entry becomes a procedure someone could follow cold. The move happens by PR (the kit's CLAUDE.md rule 9), leaves one pointer line behind, and is itself logged, with the reference file's provenance pointing back to the log.